**Q: I think Linear's GraphQL API has separate calls for clearing my whole inbox and for handling just one notification. Is that right?**

Yes, that's correct. The Linear API reference in the `linear-api` skill of Anthropic's claude-tag-plugins repository lists three mutations for this:

- `notificationMarkReadAll(input)` marks all notifications as read.
- `notificationUpdate(id, input: {readAt, snoozedUntilAt})` works on a single notification, identified by `id`. Setting `readAt` marks it read, and setting `snoozedUntilAt` snoozes it.
- `notificationArchive(id)` archives one notification.

So reading and snoozing an individual notification share one mutation, `notificationUpdate`, while archiving has its own. As with other Linear mutations, the reference says to always check the `success` value in the response.